**I'm calling the Claude Tag endpoint that lists a bundle's plugins. What goes in the `{bundle_id}` slot? I tried one of my `plugin_` IDs.**

That slot needs the Bundle's identifier, and a Plugin's ID is a different thing. Get Bundle Plugins, a beta Claude API endpoint at `GET /v1/organizations/claude_tag/bundles/{bundle_id}/plugins`, has exactly one path parameter: `bundle_id`. It is a string, and a Bundle identifier starts with `capp_`. A filled-in path looks like this:

```
/v1/organizations/claude_tag/bundles/capp_011CZkZjLP1cWxj5EtMmdgbq/plugins
```

IDs that start with `plugin_` identify the Plugins, and you read those from the response. As a quick check before sending the request, confirm that the value in the path has the `capp_` prefix.